**My Claude Code mod gets `isSent: false` from `$.ui.notify`. How do I find out why?**

Read `reason`. When the terminal notification isn't sent, the call resolves to `{ isSent: false, reason }` with one of four values:

* `disabled`: the user set `preferredNotifChannel` to `notifications_disabled`.
* `no-channel`: that setting is `auto`, and the terminal has no notification that Claude Code can send.
* `no-surface`: the session has no terminal, as in a `-p` run, the Agent SDK, the desktop app, the VS Code extension or a cloud session. You also get it for a call made before the session starts, while your mod is loading, and for a call made while Claude Code is exiting.
* `refused`: another mod's hook on `ui.notify` answered in Claude Code's place without sending.